**Q: I worry that leaning on AI will make my own skills rusty. Does Claude Academy address that, or does it just walk through features?**

Claude Academy addresses it directly. One of Anthropic's learning design principles is that AI education should increase human agency, so the Academy is centered on the problems learners face at work and in life rather than simply on how to use Anthropic's products and features. Its materials also encourage learners to keep practicing the skills that matter to them in order to prevent skill atrophy. Anthropic's August 20, 2026 post gives the collection of legal use cases as an example: it teaches how to use Claude while offering a chance to reflect on which tasks should stay with the learner.